A private equity associate opens a buyout spreadsheet the night before an investment committee meeting. Some multiples show one decimal, others show three, and the numbers sit at different edges of their cells. She wants one rule for how every figure should look.

The lbo-model skill, part of the model-builder agent plugin in Anthropic's financial-services repository on GitHub, sets Excel number formats for LBO (Leveraged Buyout) models:

- Currency: `$#,##0;($#,##0);"-"` or `$#,##0.0`, depending on the template
- Percentages: `0.0%`
- Multiples: `0.0"x"`, with one decimal
- MOIC and detailed ratios: `0.00"x"`

MOIC, which is total proceeds divided by total investment, gets two decimals for precision, while ordinary multiples get one. Currency is the one case with two options, and the template decides between them. The skill also has every numeric cell right-aligned.